When a refresh token is absent from the DynamoDB table, a Zoom OAuth request fails, and the remedy given in the Zoom plugin's `oauth-errors.md` reference is to get in touch with Zoom and ask to reauthorize the app. The wording of the error mentions the access token even though the missing item is the refresh token: "Can not find the authentication for the access token." Its code is 4737.